The Tahoe Lead Removal Project is a small North American community group that Anthropic profiled in a Claude Enterprise case study, listed under the industry category "Beneficial Deployments." The group used Claude to analyze decades of technical documentation and regulatory requirements concerning old telecommunications cables in Lake Tahoe. According to the case study, this work demonstrated community readiness and convinced AT&T to remove six miles of toxic lead cable from the lake.